Following a friend's instructions, veterinary receptionist Carmen has opened the page for her scheduling service in the Claude Connectors directory. The friend told her to press "Connect to Claude", but her screen shows a button labeled **Add**, and she worries that she has the wrong listing.

She is in the right place. To start adding a connector, which links Claude to an outside service, the user selects **Connect to Claude** or **Add** on the connector's page, whichever that page shows. Carmen selects **Add**. Some connectors first ask for details, such as a server URL or the region where the account is hosted. If hers does, she enters them and continues. On a Team or Enterprise plan, the connect button depends on whether the connector has been added for the organization.